After pausing employment-legal setup I see `[PENDING]` in the config file. Same thing as `[PLACEHOLDER]`?

No, the two markers are deliberately distinct. When you pause the cold-start interview of the employment-legal plugin (anthropics/claude-for-legal), the skill tells Claude to write a partial configuration to `~/.claude/plugins/config/claude-for-legal/employment-legal/CLAUDE.md`, put `[PENDING]` on the unanswered fields, and add this comment at the top:

```
<!-- SETUP PAUSED AT: [section name] — run /employment-legal:cold-start-interview to resume -->
```

On the next run, the pause comment leads Claude to offer to resume from that section. A file with `[PLACEHOLDER]` markers but no pause comment is instead read as a template that was never completed.